An account manager at an agency has a large spreadsheet of campaign numbers and a client executive who will read only the top few lines. He runs `/performance-report` from Anthropic's Marketing plugin and pastes in the data. The performance-report skill tells Claude how to format the result. Data is presented in tables, and key numbers and trends are set in bold. The executive summary is kept concise so that it is suitable for forwarding to leadership. If the user provided a lot of metrics, Claude includes a "detailed appendix" section for the granular data. Because his spreadsheet is large, that condition applies: he can forward the short summary to the executive while the fine-grained figures remain available in the appendix.